During a weekend hackathon, a student building a plant-watering planner in PHP pastes her Claude API key straight into the file so she can test on her laptop. A teammate asks her to push the code, and she hesitates because the key would travel with it.

For local development with the Anthropic PHP SDK, including Claude Managed Agents work, the preferred form is the argument-free client, and the key should not be hardcoded.

```php
use Anthropic\Client;

// Preferred for local development
$client = new Client();

// Only when a specific key must be injected
$client = new Client(apiKey: 'your-api-key');
```

The first form reads `ANTHROPIC_API_KEY`, `ANTHROPIC_AUTH_TOKEN`, or a profile made with `ant auth login`. She deletes the pasted key, sets the variable in her shell, and her teammate supplies his own credential the same way. The planner has no need to inject a particular key, so `apiKey:` stays out of it.